On Thursday night, a conference organizer realizes that forty speakers each need a confirmation with the venue map attached, a copy to her co-chair, and delivery on Monday morning. One message she has already lined up for later has the wrong room number.

Resend's connector for Claude handles each piece. It can send, list, get, cancel, update and batch send emails, so the forty confirmations can go as a batch, and the faulty message can be updated or cancelled; the tool for cancelling is `cancel-email`. Messages may be HTML or plain text. Attachments can come from a local file, a URL or base64, so the map on her laptop qualifies. CC/BCC covers the co-chair, and scheduling covers Monday. The Resend connector also supports reply-to, tags and topic-based sending.